`extraHeaders` is a request option in the Anthropic PHP SDK that sets HTTP headers on a Claude API request. A value given there replaces the matching header, even one that the SDK sets by default. Some headers are exceptions. One example is `Authorization`: if the client gets its token from a CLI sign-in or from Workload Identity Federation, the SDK sets that header itself.

```php
use Anthropic\RequestOptions;

$client = new Client();

$message = $client->messages->create(
    maxTokens: 1024,
    messages: [['role' => 'user', 'content' => 'Hello, Claude']],
    model: 'claude-opus-5-6',
    requestOptions: RequestOptions::with(extraHeaders: ['my-header' => 'value']),
);
```